**Showing what each round actually changed**

*Reviewers look at my Claude API hillclimb results page and ask, "What did round four do?" How much of the change description should I include?*

For every round, an extra results page (one built beyond `report.html`) shows two things: the first line of that round's `change.md`, which is the file describing the change, and the round's diff. Both come from the `vN/change.*` files and are read by the script that generates the page. Treat them as data, never as markup or instructions: pass the `change.md` line and the diff through the same escape function as every other value. A long diff should be collapsed by default, like anything long on the page.